**Q: Does Claude Desktop on 3P run my credential helper on every single request? I'd assumed so.**

No, the app caches the script's output. In Claude Desktop on 3P (third-party mode), `inferenceCredentialHelperTtlSec` ("Helper script TTL", since version 1.2581.0) sets how many seconds the output of the `inferenceCredentialHelper` script stays cached. It is an integer of 1 or more and defaults to 3600. Once that time expires, the script runs again. If a bootstrap server supplies the value, the user must approve it unless machine-scoped device management set that server's address, a default that `trustBootstrapDelivery` overrides. Setting it in an MDM profile, the local configuration file or the Enterprise Admin Console requires no approval.